**Two Mythos versions, and a beta that goes in the body**

Claude Mythos 5.1 and Claude Mythos 5.2 are the Mythos models with on-demand compaction (beta, summaries requested by the application) on this platform; Mythos 5 and Mythos Preview are not listed. They are joined by Claude Fable 5, 5.1 and 5.2; Claude Haiku 5.5; Claude Sonnet 4.6, 5, 5.5 and 5.6; and Claude Opus 4.6, 4.7, 4.8, 5, 5.5 and 5.6. Requests go through the InvokeModel API and pass the beta in the request body. The platform with these conditions is Amazon Bedrock (bedrock-runtime).